Before approving a junior engineer's first Zoom Team Chat bot, a tech lead at a property-management firm wants a short checklist for the code review.

The Team Chat samples reference in the Zoom plugin for Claude, part of Anthropic's `knowledge-work-plugins` repository, draws five best practices from Zoom's `chatbot-nodejs-quickstart`. A webhook here is an event request that Zoom sends to the bot's server.

1. Verify signatures on all webhooks.
2. Keep credentials in environment variables.
3. Use a modular route structure.
4. Handle errors with try/catch.
5. Respond to webhooks immediately with status 200.

The quickstart illustrates several of these in its own files. Its handler opens with `verifyZoomWebhookSignature(req)`, it ships an `.env.example`, and its `routes/` folder splits webhook handling and the OAuth flow into separate files. The lead can check the pull request against each of the five items.